**Q: My agent needs a shell, and I've already cut its network down to two trusted hosts. Anything left to do?**

Yes: set the permission policy on the `bash` tool. In Claude Managed Agents (beta), `permission_policy` is the per-tool setting for approving risky actions (`permissionPolicy` in Java and PHP, `PermissionPolicy` in C# and Go).

The network limit alone leaves room because a cloud environment grants access by host, not by operation. The sandbox can send uploads, such as `git push` or package publishing, to either of your two hosts, and it can use any credential a command supplies, even one hidden in text the agent reads. The general recommendation is `auto` on most tools, with `always_ask` instead on a tool whose changes outside the sandbox you cannot undo, or that relayed end-user text alone should not trigger.